**When a task needs a few passages from a long document**

A question often turns on a handful of pages in a lengthy file. Placing a rendered image of each page in Claude's context window spends input tokens on material that does not affect the answer. The cheaper approach on the Claude API keeps the document outside the context: it is uploaded, and Claude pulls out only the relevant pages or passages. Anthropic's cost optimization cookbook recommends this upload-and-extract handling for PDFs in place of rasterizing the whole file.